**Continue with Claude dialog box: connector-based exceptions**

The **Continue with Claude** dialog box of sign-up from your connector, a Sign in with Claude beta feature, is skipped in three cases that depend on the connector. One is a connector that displays a form in Claude before it connects, such as a region picker, a field for a server URL, or another required field. Another is a server that the person added as a custom connector. The third is a connector whose button reads **Reconnect** or **Re-authorize**, for example after a failed connection.